# Troubleshooting: the client-side MCP helpers are missing from my project

**Symptom.** You have the Anthropic SDK installed, but your code cannot use the client-side Model Context Protocol (MCP) helpers, the functions that convert MCP tools, prompts and resources into Claude API types.

**What to check.** Each language packages the helpers differently, and you need both the Anthropic SDK and an MCP SDK. Compare your setup with the entry for your language.

**Python.** The helpers belong to the `mcp` extra. Run `pip install "anthropic[mcp]"` and confirm that the interpreter is Python 3.10 or newer.

**TypeScript.** Two packages are required: `npm install @anthropic-ai/sdk @modelcontextprotocol/sdk`.

**C#.** Add the helpers with `dotnet add package Anthropic.Mcp`. That package is separate from the MCP client, which you add with `dotnet add package ModelContextProtocol`, the official package.

**Go.** Look for the `mcp` subpackage of the Anthropic Go SDK, built on the MCP Go SDK: `go get github.com/anthropics/anthropic-sdk-go/v2/mcp`.

**Java.** The base dependency is not enough. Declare the MCP artifact beside it, as in this Gradle configuration:

```kotlin
implementation("com.anthropic:anthropic-java:3.27.0")
implementation("com.anthropic:anthropic-java-mcp:3.27.0")
```

Check the Java version too. The base SDK supports Java 8, but `anthropic-java-mcp` needs Java 17 or later, so a project that already calls Claude on an older Java release has to upgrade first.

**PHP.** The helpers depend on the official MCP PHP SDK: `composer require "anthropic-ai/sdk" "guzzlehttp/guzzle:^7" "mcp/sdk"`.

**Ruby.** The official `mcp` gem is what the helpers use: `bundle add anthropic mcp`.